Claude Managed Agents, a beta feature of Claude Platform, replaces a hand-written agent loop with managed infrastructure. It targets agents built directly on the Messages API: programs that call `client.messages.create()` in Python (`POST /v1/messages` over HTTP) repeatedly, execute each tool call Claude requests, and append the results to the conversation history. Migrating such an agent to Claude Managed Agents removes most of that loop code from the application.